The Outliner plugin, which brings Apple Notes, Reminders, Calendar, Contacts, Messages and Mail into Claude through Outliner Pro on a Mac, is used in two ways depending on where Claude is running. In Claude Code, it is used through the outliner command. Everywhere else, it is used through the Outliner connector.